**`hooks` and `include_hook_events` (Claude Agent SDK for Python)**

`hooks` is the `ClaudeAgentOptions` field that holds hook configurations for intercepting events. Its type is `dict[HookEvent, list[HookMatcher]] | None`, so each event key maps to a list of matchers, and its default is `None`. A second field, `include_hook_events`, is a `bool` that defaults to `False`. Setting it to `True` puts hook lifecycle events into the message stream, where they appear as `HookEventMessage` objects.

```python
from claude_agent_sdk import ClaudeAgentOptions

options = ClaudeAgentOptions(
    hooks=my_hooks,  # dict[HookEvent, list[HookMatcher]]
    include_hook_events=True,
)
```